Writing a short briefing for her operations team, a knowledge manager at a logistics firm needs a sentence on what the vendor says its Claude integration is for and what it is built on.

The Atlassian listing in the Claude marketplace gives her that wording. It says Atlassian's Rovo MCP Server, the server behind the Atlassian connector, helps "teams tap into structured enterprise knowledge wherever they work," and that it does so "while preserving data privacy." The listing names the foundation as well: the server leverages Atlassian's Teamwork Graph, which the listing calls "open, interoperable." These are the listing's own claims, so her briefing attributes them to it. She can point out that Teamwork Graph also appears in the connector's tools, which include getTeamworkGraphContext, getTeamworkGraphObject and addTeamworkGraphContext.